Compliance API setup on Claude Models on Google Cloud (Anthropic managed) works as follows. A user with the `roles/claude.admin` IAM role opens the Claude Console from the Google Cloud console, goes to the Compliance page and turns on the **Compliance API** toggle. To read the Activity Feed afterward, take the base URL without the workspace, append `/v1/compliance/activities`, and authenticate with Google Cloud credentials. No Compliance Access Key or Admin API key is created.